Suppose a cloud session in the Code tab of Claude Desktop created a branch, your computer doesn't have it, and opening the session in the Claude Code CLI shows "Branch doesn't exist yet". You want that branch available locally and checked out. Two commands do this in order: one fetches the branch from `origin`, and the next switches to it.

```bash
git fetch origin <branch-name>
git checkout <branch-name>
```

Here `<branch-name>` stands for the name of the branch shown in the session.